A city transit planner asks an in-chat table for every bus stop event, and the server has to cut the list short to fit. The developer worries that the planner will take the partial list for the full one. The `build-mcp-app` skill's payload-budgeting reference, in the mcp-server-dev plugin of anthropics/claude-plugins-official, addresses this. Truncating rows is the last resort for an MCP app server staying under its own payload cap of about 130KB, used only after full rows and pruned columns have both proved too large. When the server does truncate, it should include `{ truncated: N }` in the payload. The widget, the UI rendered in chat, can read that value and label the data as truncated for the person viewing it.